**Here's an edge case I hit: a browser call opened a new tab and then failed. Do I save the `tab_opened` event and send it with the next result?**

Don't defer it. In the Claude Messages API, a tab opened during a failed browser toolset call never gets a later `tab_opened` state change. The `browser_state` block is allowed only on a non-error `tool_result`, so the failed call carries none. On the next result, list the tab in `tabs`, which is the full inventory of tabs open after that call, with its `tab_id`, `title` and `url`. The `tab_opened` type is reserved for tabs opened by the same call that the result answers.